On a branch that hasn't been merged yet, a developer of a ski-rental booking system drafted new pricing-update instructions for her agent. Test runs keep following the old text, even after she pushes more edits while a run is open.

Two rules in Claude Managed Agents (beta) explain this. Skills, the `SKILL.md` instruction folders discovered under `.claude/skills` in a mounted repository, follow the checked-out state. If the `github_repository` resource sets `checkout` to a branch or commit, the skills come from there; otherwise they come from the default branch. Her resource set nothing, so the agent got the default branch's version.

The scan also runs just once, at session start, and commits pushed mid-session aren't picked up. She sets `checkout` (`Checkout` in C# and Go) to her branch, then starts a new session after each push she wants to test.